**Output rules for the `inferenceCredentialHelper` script**

The script that `inferenceCredentialHelper` points to in Claude Desktop on 3P (third-party mode) supplies the inference credential, and it has two requirements. It must exit with code `0`. Its standard output must hold only one of two things: the token by itself, or a JSON object that also lists headers to send with each request.

```json
{"token": "...", "headers": {"Name": "Value"}}
```

Banners, prompts and log lines are not allowed on standard output.